A team lead's developers now let AI agents write much of their code, and she needs a way to check that output for bugs and security holes. She also wants to know which AI sits behind any checking tool she adopts.

Sonar's platform, SonarQube, provides AI code verification: it helps developers automatically detect and fix quality, reliability and security issues. Sonar's listing in Anthropic's "Powered by Claude" directory, a curated list of businesses that use Claude, answers her second question directly: "Claude powers Sonar’s AI features across CI, IDEs, and AI agents." CI is continuous integration, and IDEs are the integrated development environments where developers write code.

The listing adds that Sonar's solutions guide agentic development, verify agentic output, and solve identified issues through automated remediation. Sonar appears under Cybersecurity and Coding tools.